A startup's technical lead, Owen, has two recurring headaches: pull requests wait too long for a first look, and the monthly cloud bill keeps surprising him. He hopes to address both with agents built in the Agent SDK workshop (anthropics/agent-sdk-workshop) and assumes the supplied tools will be enough.

They will not be. The workshop does name both agents as ideas, but it places them among those that need a new tool. The Code reviewer needs `get_pr_diff`, backed by the GitHub API. The Spend analyzer needs `get_cloud_costs`, backed by AWS Cost Explorer or GCP Billing.

Owen's plan therefore starts with adding the missing capability: `get_pr_diff` if he tackles the review queue first, or `get_cloud_costs` if the bill is more urgent.